**SEP-2596's trailing window suggestion**

SEP-2596, the Model Context Protocol's feature deprecation policy created on 2026-04-17, suggests a fix for SDK consumers who skip past a feature's Deprecated marker. Tier 1 SDKs would be required to support every specification revision released as Current within a trailing window at least equal to the twelve-month deprecation floor, the minimum time between deprecation and removal. SEP-2596 did not adopt this as a rule. It raised the idea as an open question, to be handled in an amendment to SEP-1730, the SDK tiering system.